**Decision guide: can your organization use the Claude Enterprise Analytics API cost endpoints?**

Anthropic announced on May 7, 2026 that four new endpoints in the Claude Enterprise Analytics API let admins pull token usage and USD cost. Three questions show how the release applies to a given organization.

**Which plan is the Claude Enterprise organization on?**

- *Consumption plan:* this is the group that the beta is for. Admins of these organizations can pull both token usage and cost in US dollars.
- *Seat-based plan:* cost data only covers extra usage, so the figures describe that part of spending and nothing more.

**Is a beta release acceptable for the intended use?**

The endpoints were released in public beta. Anyone who builds reporting on them should record that status alongside the May 7, 2026 date.

**Is the Primary Owner available to set it up?**

Getting started takes two actions by the organization's Primary Owner. The first is turning on access at `claude.ai/admin-settings/api-access`. The second is creating a key that has the `read:analytics` scope.

**Putting the answers together.** An organization on a consumption plan that accepts a public beta can ask its Primary Owner to enable access and create the key. An organization on a seat-based plan should first decide whether cost data limited to extra usage answers its question.